**Q: My Managed Agents sessions run several threads in parallel, and I've been estimating runtime cost from `stats.active_seconds`. That's the billed time, right?**

No. A Claude Managed Agents session (beta, header `anthropic-beta: managed-agents-2026-04-01`) has two fields named `active_seconds`, and they treat concurrent threads differently:

- `usage.active_seconds` counts the time during which at least one thread was in running status, so overlapping activity counts once.
- `stats.active_seconds` adds up each thread's own active time.

Suppose two threads run side by side for the same 60 seconds. That stretch adds 60 to `usage.active_seconds` and 120 to `stats.active_seconds`. Runtime cost is priced on `usage.active_seconds`, so switch your estimate to that field. With concurrent threads, the `stats` figure overstates the priced duration.